A logistics company has moved its shipment-tracking assistant to Claude Platform on AWS. The team lead opens the Claude Console intending to add three engineers to the project's workspace and choose a role for each, as she did before the move.

That step does not apply on this platform. On Claude Platform on AWS, and also on Claude Models on Google Cloud (Anthropic managed), the cloud provider's identity and access management (IAM) controls who can call the API in a workspace. Members and workspace roles such as Workspace Developer are not assigned there, even in the Claude Console.

She grants the engineers access on the cloud side. On AWS, that means IAM policies that name the workspace's Amazon Resource Name (ARN). On Google Cloud, it means IAM roles granted on the Google Cloud project.